**Q: I figured any attendee's client could change who gets to ask AI Companion questions in a Zoom meeting through the Windows Meeting SDK. Is that how it works?**

It isn't: changing AI Query settings is host-only. Before changing anything, call `CanChangeQuerySetting(canChange)` on the `IMeetingAICompanionQueryHelper`. Call `ChangeQuerySettings()`, which sets who can ask questions, only if the result is `SDKERR_SUCCESS` and `canChange` is true. `GetSelectedQuerySetting()` returns the current `MeetingAICompanionQuerySettingOptions` value.

```cpp
bool canChange = false;
SDKError err = queryHelper->CanChangeQuerySetting(canChange);
if (err == SDKERR_SUCCESS && canChange) {
    queryHelper->ChangeQuerySettings(
        MeetingAICompanionQuerySettingOptions_WhenParticipantsJoin);

    MeetingAICompanionQuerySettingOptions currentSetting =
        queryHelper->GetSelectedQuerySetting();
}
```

The option used here lets participants ask about discussions since they joined.